**Do Claude message threads count as zero data retention?**

*Threads never hit disk, so I figured they qualify for ZDR. And if they don't, does trying them spoil ZDR for everything else we call?*

Neither assumption holds. Message threads, meaning `/v1/messages` requests with the `thread` parameter (beta header `message-threads-2026-08-12`), are not eligible for zero data retention (ZDR). A thread keeps the conversation, system prompt and tools on the server between requests. Those contents do stay in memory, encrypted, and off durable storage, but they can remain for up to 1 hour after the thread's last use, and the feature's ZDR status is "not eligible." As for your second worry, using message threads does not affect your use of other ZDR eligible features.